# The `App` class: how an MCP app widget talks to its host

An MCP app is an MCP server that also serves interactive UI components, called widgets, which the chat host renders inline inside an iframe. The `build-mcp-app` skill, part of the `mcp-server-dev` plugin in the anthropics/claude-plugins-official repository, explains how the script inside that iframe communicates with the host. It uses the `App` class from the `@modelcontextprotocol/ext-apps` package.

The link is a persistent bidirectional connection. A widget stays alive for as long as the conversation is active, and during that time it receives new tool results and sends the user's actions back.

Startup follows a fixed order: construct the `App` with a name and version, set the handlers before connecting, and then await `app.connect()`. In the code below, `globalThis.ExtApps` comes from the ext-apps bundle that the server has inlined into the widget HTML.

```js
const { App } = globalThis.ExtApps;
const app = new App({ name: "ContactPicker", version: "1.0.0" }, {});

app.ontoolresult = ({ content }) => {
  const contacts = JSON.parse(content[0].text);
  render(contacts);
};

await app.connect();

function onPick(contact) {
  app.sendMessage({
    role: "user",
    content: [{ type: "text", text: `Selected contact: ${contact.id}` }],
  });
}
```

Two handlers bring tool data from the host into the widget. `app.ontoolresult` receives the tool's return value; here it destructures `content` and parses the JSON held in `content[0].text`. Its counterpart, `app.ontoolinput`, receives the tool's input arguments, meaning what Claude passed.

Going the other way, `app.sendMessage` injects a message into the conversation. The skill describes it as the typical "user picked something, tell Claude" path, and `onPick` above uses it with the role `"user"` and a text content item. A second method, `app.updateModelContext({...})`, updates context silently and produces no visible message. It suits state that Claude should know about but that shouldn't clutter the chat.